How much freedom does the author of a Claude API cost report have? Two things are locked: the order of the parts and the columns of the shortlist table that ranks cost levers. The rest can be adapted. The ending always tells the reader what comes next, whether that is a request for measurement budget, an eval to build first, or "no changes recommended". These rules make up the report skeleton of `/claude-api cost-optimize`.